A small agency's support assistant should pick only from a couple of document routines on its own. Lena, its developer, also wants to trigger a vulnerability scan from a nightly job, and she has been swapping configurations back and forth to allow it.

The swap is unnecessary in the Claude Agent SDK. The scan is an Agent Skill, a `SKILL.md` file in its own directory. The `skills` option limits which skills Claude can invoke, but sending `/<name>` in a prompt dispatches a skill directly, and this works even when the name isn't listed. In Python:

```python
options = ClaudeAgentOptions(skills=["pdf", "docx"])

async for message in query(prompt="/security-check", options=options):
    print(message)
```

The `security-check` skill runs because Lena asked for it by name, while Claude's own choices in the main conversation stay limited to `pdf` and `docx`.